A game developer works in a large codebase with Claude Code and wants conversations on his current model to run longer before being compacted, both today and next week, without retyping anything.

The `/autocompact` command with a value does this. It sets the auto-compact window, meaning how full the context window gets before compaction:

```text
/autocompact 500k
```

Claude Code applies the size to the session he is in and stores it in his user settings, under the current model in `modelSettings`. Later sessions on that model pick it up. This per-model saving applies from v2.1.288 onward.

One exception matters if his studio controls configuration. When a higher-priority settings scope, such as managed settings, defines its own window for that model or for all models, his value is still saved, but the session keeps the window from that scope. The command tells him when this happens.